A workshop trainer has slides with text in many sizes, some at 32pt, some at 24pt and some at 18pt. She is having them restyled to match Anthropic's look and wants to predict which lines will end up in which typeface. The brand-guidelines skill in the GitHub repository anthropics/skills, a set of instructions for applying Anthropic's brand colors and typography, draws the line by size. Text of 24pt and larger counts as a heading and gets the Poppins font, while body text gets the Lora font. The threshold includes 24pt itself, so her 32pt and 24pt lines are headings set in Poppins. Her 18pt lines fall below the cutoff, and as body text they are set in Lora.